**Decision guide: does the Cloudflare plugin for Claude match a project?**

A developer browsing the Claude plugin marketplace on claude.com can check the plugin called Cloudflare against a project by asking three questions. The answers below rest on what the marketplace listing claims for the plugin.

**Is Cloudflare the target platform?** The plugin is meant for applications on Cloudflare, and its Skills are described as "Skills for the Cloudflare developer platform." A project that runs on Cloudflare passes this first check.

**Which stage is the work at?** Three stages fall within the stated purpose: building, testing and deploying. A team writing a new Cloudflare application, one checking that its application works and one ready to deploy are all doing work the listing names. For these stages the plugin relies on platform guidance Skills and on the Cloudflare MCP server, where MCP means Model Context Protocol.

**Does the subject appear among the Skills?** The listing names six areas, and each lines up with a kind of task:

| If the task involves | The listed area is |
|---|---|
| An application built on Workers | Workers |
| Code that uses Durable Objects | Durable Objects |
| Work with the agents software development kit | Agents SDK |
| An MCP server | MCP servers |
| The Wrangler command-line interface | Wrangler CLI |
| The performance of a web application | web performance |

As an example, a developer whose application uses Workers and Durable Objects and who works with the Wrangler CLI touches three of the six listed areas.